`memory_store.deleted` is the only webhook event that Claude Managed Agents (beta) sends when a memory store is deleted. The deletion cascades to the store's memories and memory versions, yet no per-memory events accompany it, because individual memories and memory versions never emit webhook events. Most webhook events are followed by a `GET` for the resource, but here no object remains, so a handler treats the event itself as final.